**Why does Claude Opus 5.6 seem to know how fast it writes?**

*I asked Claude Opus 5.6 how long a refactor would take, and it brought up how quickly it produces text. I never put anything like that in my prompt. Where is it getting this?*

That information comes from the Claude API. For Claude Opus 5.6, the API adds a short note to the system prompt that gives the model its approximate writing speed. The model draws on that figure when it makes rough estimates of how long something will take. Because the note sits in the system prompt, Claude Opus 5.6 might mention its speed in a reply, and it might even repeat the note itself. Seeing either in your output doesn't mean that your own prompt was set up wrongly.